**Getting information out of images with Claude**

To pull structured data from a picture such as a nutrition label, a developer can combine Claude's vision with tools, as the May 2024 Claude Cookbook recipe "Using vision with tools" does. Other image tasks map to March 2024 recipes. Text in images and PDFs is handled in "How to transcribe documents with Claude", and charts and presentations in "Working with charts, graphs, and slide decks". The basics of sending an image to the Claude API are in "Getting started - how to pass images into Claude".